A bakery chain's developer has just deployed a recipe-scaling helper next to older services that all get machine identities from SPIRE. He opens the Claude Console to connect it, then realizes SPIRE has never been told the new helper exists.

Workload Identity Federation (WIF) with SPIFFE assumes some groundwork on his own side first. The SPIFFE deployment must already be issuing workload identities. Each workload that needs to call the Claude API must have a registration entry. And JWT-SVIDs, the signed-JWT form of a SPIFFE identity, must be available to those workloads, because WIF does not accept X.509-SVIDs.

So he adds a registration entry for the helper and gives it a way to fetch a JWT-SVID with the audience `https://api.anthropic.com`, using spiffe-helper or the Workload API `FetchJWTSVID` call. After that, he moves on to configuring Anthropic.